An IT administrator at a logistics firm has connected a dozen internal tool servers to Claude Desktop on 3P (third-party deployments), and she worries that every tool's definition sits in the context window whether a session needs it or not. Her workaround so far has been asking staff to disconnect servers they rarely use.

MCP tool search addresses this. MCP, the Model Context Protocol, is how those servers offer tools, and tool search loads MCP tool schemas on demand instead of inlining every schema into the context window.

There is a condition on the network side. With tool search on, sessions send experimental request headers and fields to the LLM gateway or provider, which has to accept them. She should check her gateway against that request shape before rollout, and remember that tool search is off by default on some deployments, such as Microsoft Foundry.